Getting Claude Code's underlying capabilities without matching the investment behind them was part of the appeal for StackBlitz, whose AI team is small. Founding Engineer Dominic Elm said, "We have a couple people, but it's probably still nowhere near the people that are working on Claude Code." Bolt could inherit those capabilities because its agent runs on a developer toolkit that shares Claude Code's harness, the Claude Agent SDK.